An SDK team wants its Claude Code plugin offered only in projects that depend on its npm package. Matching every `package.json` by name would reach far too many people.

The `manifestDeps` relevance signal matches dependencies declared in package manifests Claude has read this session. Each entry has the shape `{ "file": "...", "pattern": "..." }`, and both values are regular expressions: `file` is tested against the manifest's path and `pattern` against its contents. In `marketplace.json`, with `<SDK_PACKAGE>` standing for the package name:

```json
"relevance": {
  "signals": {
    "manifestDeps": [
      {
        "file": "[/\\\\]package\\.json$",
        "pattern": "\"<SDK_PACKAGE>\"\\s*:"
      }
    ]
  }
}
```

The field allows 10 entries, with each value at most 256 characters. Manifest files larger than 512 KB are skipped, so a dependency in such a file doesn't match. Terminal users see the suggestion only once the marketplace is allowlisted in managed settings.